Group mappings and the bulk assignment tool are the two paths for migrating Claude Enterprise members to custom roles. Group mappings, which assign roles based on identity provider groups, are only for organizations that already enabled them for role assignment. The bulk assignment tool on the Members page serves every other organization. An organization that hasn't enabled group mappings should not turn them on during role-based access control (RBAC) setup: doing so without first assigning all members to mapped groups can make members lose access to the organization.